**Removing the version and fingerprint text from the top of the system prompt**

While inspecting the requests that Claude Code sends, a platform engineer called Henrik notices text at the very start of the system prompt that nobody on his team wrote. He wants it gone and wonders whether dropping it will alter caching.

That text is the attribution block, which holds the client version and a prompt fingerprint. Claude Code leaves it out when `CLAUDE_CODE_ATTRIBUTION_HEADER` is `0`:

```bash
export CLAUDE_CODE_ATTRIBUTION_HEADER="0"
claude
```

On a direct connection to the Anthropic API, caching is unaffected whether the block is present or absent. One exception matters if Henrik keeps checking traffic: in some direct-connection setups, Claude Code keeps the block on the classifier requests that it sends in auto mode, even with the variable set to `0`.